**A default that moved from Manual to auto at v2.1.326**

Eligible Claude Code sessions open in Manual mode (`default`) by default on v2.1.285 through v2.1.325, while terminal and VS Code sessions on v2.1.326 and newer open in auto mode, the classifier-reviewed mode. This version split applies to organizations that have the HIPAA configuration applied. To keep terminal sessions starting in Manual mode, set `permissions.defaultMode` to `"default"`. To remove auto mode entirely, set `permissions.disableAutoMode` to `"disable"` in managed settings.